**`workflow_run.phase_started` and `workflow_run.phase_ended`**

`workflow_run.phase_started` and `workflow_run.phase_ended` are session events in Claude Managed Agents (beta) that mark a phase of a workflow run beginning and finishing. A workflow run executes a program that the agent wrote to run many agents, and its phases are stages such as "Read the contracts" followed by "Reconcile the findings". A client reads these two event types from the session's events to rebuild the run's progress.